**What values does keep take for thinking clearing? Can I pass 0? Can I keep everything?**

Zero isn't allowed, but keeping everything is. In the Claude API's context editing beta (header `context-management-2025-06-27`), the `keep` option of `clear_thinking_20251015` controls how many recent assistant turns retain their thinking blocks. It has two forms. The object `{"type": "thinking_turns", "value": N}` preserves thinking for the last N turns, and N must be greater than 0. The string `"all"` preserves every thinking block, which is the setting that maximizes prompt cache hits. In Python, the second form is passed to `client.beta.messages.create` like this:

```python
context_management={
    "edits": [
        {
            "type": "clear_thinking_20251015",
            "keep": "all",
        }
    ]
},
```